**Q: What should go in my prompt if I want Claude to build a program design toolkit?**

Describe the program first: who it serves, how many people participate each year, how it is structured, and what outcomes you are targeting. One sample prompt names young adults ages 18-26 from underserved Detroit communities, 120 participants annually, a 6-hour virtual course plus 4 one-on-one coaching sessions, and targets of 80% completion, 60% job placement within 90 days and a $40K average starting salary.

Then list the components you want Claude to build in Excel:

- Program description with mission and goals
- Logic model (inputs → activities → outputs → outcomes)
- SWOT (strengths, weaknesses, opportunities, threats) analysis with recommendations
- Evaluation framework with indicators and data collection methods
- Resource planning (staffing, budget)
- Executive dashboard